The owner of a print shop calls his insurance agent back an hour after hearing a price. He wants to see a higher limit, and he mentions that one detail he gave about the business was wrong. The agent would like to update the existing quote and avoid building a new one.

MGT Quoting, the Claude marketplace plugin for quoting MGT small-business commercial insurance, supports this kind of revision. A licensed agent can change limits, coverages, or business details in conversation. She tells Claude the new limit and the corrected detail about the shop.

Claude then re-validates the quote and re-rates it, so the edited version goes through validation and rating again. Like every quote from the plugin, the revised one stays subject to MGT underwriting review, and Claude doesn't bind coverage or take payment.